**Which comes first, removing the token from Kubernetes or asking the Owner to kill it? Setup just passed on our Claude Enterprise MCP tunnel.**

Start in the cluster. If a setup token was stored for this install, delete its Secret:

```bash
kubectl -n mcp-tunnel delete secret tunnel-setup
```

Don't touch the install's `certificates.setupTokenSecret` value. It stays set, and later upgrades and syncs work even though the Secret is gone.

Then go to the Owner. Removing the Secret doesn't revoke anything, so the token remains usable for adding or revoking a CA until an Owner revokes it under **Setup tokens** on the tunnel's page, or until it expires. After revocation, compare the tunnel's listed CAs with the fingerprints from your installs.